Copying a suggested install line into a Claude Code plugin's README and rerunning validation normally makes the README suggestion disappear. If it persists, check whether the pasted line still says `<owner>/<repo>`, a placeholder that must give way to the marketplace's real source. The suggestion in question is the `Advice` block from `claude plugin validate`, present in Claude Code v2.1.295 or later, and the line belongs in the specific README that the block names.